Monday's demo at an elevator maintenance firm goes badly: Claude is asked for service histories five times, and all five calls to the internal tool fail. The developer is puzzled, because the signing certificate was accepted on Friday with no complaint.

On an MCP tunnel in Claude Enterprise, this pattern has a known possible cause. An intermediate certificate authority (CA), meaning one signed by another CA, uploads without an error, yet each request fails when the tunnel has no other CA. The developer inspects the uploaded certificate and finds that the corporate root issued it, and it is the tunnel's only CA. The tunnel requires a private, self-signed root that is dedicated to it. The fix is to supply such a root and, if the firm issues the server certificate, to have that root sign it directly.